When a workload under SPIRE needs a credential for Claude API federation, it asks the Workload API and receives one on demand. What comes back is a regular signed JSON Web Token that carries the workload's stable identity URI, made of a trust domain and a path: `spiffe://<trust-domain>/<path>`. SPIFFE assigns such a URI to every workload. The token that conveys it is called a JWT-SVID, and Anthropic's Workload Identity Federation accepts it.